An engineering manager circulated a list of handy Claude Code commands, and one contractor replied that several of them never show up when he types `/`. He asked whether his installation was damaged.

A shorter list can be normal. Claude Code leaves most commands that aren't available to a user out of the `/` menu, and some commands carry conditions. `/teleport`, which pulls a cloud session into the terminal, requires a claude.ai subscription. `/whiteboard` doesn't appear when the organization has the Whiteboards template turned off.

The contractor can type the full command and submit it to see what Claude Code says. For an unavailable command, the response is either "Unknown command" or a message that says why the command is unavailable. Because the menu omits most of these commands but not all, a listed command can still be unavailable.